# Decision guide: remote control or SSH for Ubuntu in WSL

You have Ubuntu in Windows Subsystem for Linux (WSL 2) on your own PC and want Claude Science to run code in it. Two connection methods work, and they differ mainly in protection.

| | Remote control | SSH |
| - | - | - |
| Sandbox | Code runs in a sandbox | Shell commands run with no sandbox and can change your Windows files too |
| Setup | Run the **Add compute** command in the Ubuntu terminal | Install and start an SSH server, then connect from the Claude desktop app |
| Keep open | The terminal where you ran the command | The Ubuntu window, open or minimized |
| After a restart | Run the command again | Open Ubuntu again |

**Choose remote control** when you want code confined to a sandbox, which limits the files and sites it can reach. Copy the command from **Add compute** under **Remote compute** at claude.ai/science and run it in Ubuntu. That terminal has to stay open for you to stay connected.

**Choose SSH** only if you accept unsandboxed shell commands. In the Ubuntu terminal, run:

```bash
sudo apt install openssh-server bubblewrap
sudo service ssh start
hostname -I
```

The last command gives Ubuntu's address. Then add an SSH connection in the Claude desktop app (version 18.57950 or later) from **Science**, **Add compute**. As the SSH host, enter your Ubuntu username and that address in the form `username@address`. Select **Trust and connect**, and type your Ubuntu password.

Should Claude fail to connect over SSH later, run `hostname -I` in Ubuntu again to check the address.